**Troubleshooting the EFS bucket Terraform apply**

These entries cover the Terraform setup that creates the Amazon S3 bucket, KMS key and Anthropic IAM roles for Enterprise Frontier Safeguards (EFS) on Claude Platform.

**The apply stops over the region.** `AWS_REGION` or the AWS profile sets a region other than the `region` variable. Align both with the region you applied in before or, on a first apply, the one in the Claude Console's command. Without such a command, Anthropic recommends us-east-1. AWS GovCloud (US), China and other separate parts of AWS are refused outright.

**Nothing is created for the chosen name.** The bucket name already exists, in your account or someone else's.

**"Test setup" fails after a clean apply.** Check that the bucket sits in the region entered in the Console; any other region fails.

**A repeat apply stops over an id.** Role names include a 20-character digest of `organization_id`, `user_profile_id` and `bucket_name`. Restore the original values. Forcing the change replaces the roles, which cuts Anthropic off once "Test setup" has passed. Only `review_expiry_days` may change, along with `transcripts_expiry_days` when Anthropic provides a number.

**The plan deletes roles such as `anthropic-efs-ingest`.** An older file was applied in this directory, and its role names lack the digest. Applying would delete them and end Anthropic's access to that bucket. Leave the roles alone and contact Anthropic.

**Your own role is refused by the bucket.** The bucket policy rejects IAM roles whose names begin with `anthropic-efs-`, apart from roles in the same account that have no path and start with that prefix, the digest and a hyphen. Keep `anthropic-efs-` out of the name and path of your roles, including the one that runs Terraform. Editing the policy is not the fix: bucket configuration, bucket policy, key policy, roles and role policies stay as applied, except for setting `review_expiry_days`.